A reader auditing an element chart needs to know the origin of the elements listed in it. Possible origins include a statute with its cite, a Restatement section, a parse of a patent claim, or a pattern jury instruction such as a CACI number, an NYPJI section or a federal circuit pattern charge. Anthropic's `/claim-chart` skill, in the litigation-legal plugin of the claude-for-legal repository, records that origin on a spreadsheet tab it credits with making the chart auditable, named `_elements`.